Before approving a sprint, the lead of a crossword-hint app wants to know how much of the code would fail on Claude Sonnet 5.6. Her current method is searching the repository by hand and pasting suspicious lines into a spreadsheet, and nobody is allowed to touch the files yet.

Claude can produce that survey through the `/claude-api` command. This prompt reports what would break and leaves the code unchanged:

```text
/claude-api list what breaks moving to claude-sonnet-5-6. Don't edit code.
```

The report suits the planning stage, since it shows the work ahead while the project stays as it is. Once the sprint is approved, a second prompt has Claude migrate the existing project:

```text
/claude-api migrate this project to claude-sonnet-5-6
```

Both prompts name the target by its model ID, `claude-sonnet-5-6`.